**My code looks for `api_key_id` on the flagged message's actor and finds nothing on Google Cloud. What should it read?**

`api_key_id` belongs to the `api_actor` type, which is used for workspace keys on Claude Platform. On Claude Models on Google Cloud (Anthropic managed), a flagged message read through the Safety Cases API (beta, part of the Compliance API) gives its sender as a `federated_actor` that names the Google Cloud caller. Read two fields from it:

* `subject` is the caller's identifier.
* `provider.project_number` is the project's number.

Handle a `null` `actor` as well, which means Anthropic recorded no sender for that message. These fields describe the caller, so finding the person who wrote the prompt takes your own logs.